**IDC Quanta plugin: what's included?**

One item. Under "What's included," the Claude marketplace listing for IDC Quanta names `idc-quanta` and describes it as "IDC market intelligence and technology sourcing, grounded in live IDC data." The item's description goes on to list market intelligence topics, among them market size, growth and forecasts, vendor revenue, share and rankings, and IT and vertical spending. The plugin as a whole requires an IDC subscription.